The owner of a design-system plugin wants Claude Code to promote it to front-end developers, but he worries about everyone else. Would the backend team get tips about it all day, or would the plugin drop out of the browsable list for people doing unrelated work?

Plugin relevance causes neither. A `relevance` block in the plugin's `marketplace.json` entry defines signals, which are patterns that Claude Code tests against the current session, such as the working directory or files Claude has read. While none of those signals match, the plugin keeps its normal position in the Discover list of `/plugin`, and Claude Code does not show it as a spinner tip.

A backend developer can therefore still find the plugin in its usual place. The pin at the top of Discover and the tip below the spinner appear only when a signal matches and the plugin isn't installed.